`fromArray()` and `withContent()` belong on the role classes in the Claude API PHP SDK for API version `2026-10-21`. Those classes are `UserMessageParam`, `AssistantMessageParam`, and `SystemMessageParam`, and each one sets `role` itself. Calling either method through `MessageParam` makes PHP throw "Call to undefined method".

```php
// Throws "Call to undefined method"
(new MessageParam())->withContent('Hello, Claude');

// Works
(new UserMessageParam())->withContent('Hello, Claude');
```

`MessageParam::fromArray()` needs the same change of class name.